Boris Cherny, Head of Claude Code, opened the keynote at Code w/ Claude London 2026 by describing the first time he felt the "magic" of coding. In secondary school he wrote TI-83 programs that solved his math homework and tests. He also taught himself HTML so that his eBay listings for Pokémon cards would sell better. Anthropic's recap noted that he learned by tinkering and found it exciting when something ran.